OpenID Connect (OIDC) is how a Claude Code GitHub Actions workflow authenticates to Amazon Bedrock, Google Cloud's Agent Platform, or Microsoft Foundry. The cloud account is configured to trust the workflow's OIDC token, so no long-lived cloud credential is stored in the repository. A misconfiguration of OIDC is the usual cause of authentication errors in these workflows, which makes it the place to look when one appears.